`createAnnotatedPriceChart(canvasId, labels, prices, earningsDates, ticker)` is the Chart.js helper in the S&P Global plugin's earnings-preview-beta report template that plots daily closing prices and marks earnings dates. Each date is an object of the form `{ date, label, move }` and becomes a dashed vertical line. The line is red when the `move` string starts with '-' and green otherwise, and label positions alternate between 'start' and 'end'. The template's sample `earningsDates` are:

```js
[
  { date: '2025-05-15', label: 'Q1 FY26', move: '+3.2%' },
  { date: '2025-08-15', label: 'Q2 FY26', move: '-1.8%' }
]
```